**`/resume` in the Claude Desktop Code tab**

Typed in the prompt box of Claude Desktop's Code tab, `/resume` picks up a session that was started in the Claude Code CLI. The steps are:

1. Close the session in the terminal.
2. Type `/resume` in the Desktop prompt box.
3. Select the session from the list.

The list shows sessions started from the CLI on this computer. It can be searched by title, folder, or branch, and it previews where each session left off. The command is available in local sessions only, not in SSH, WSL, or cloud sessions.